**Loading local custom plugins into an agent session**

Custom plugins stored at local paths can be loaded into a session that the TypeScript Agent SDK starts with `query()`. Each one is described by an `SdkPluginConfig`, and the configs are gathered in an array that is empty (`[]`) until the application fills it. That array is the value of the option `plugins`. Both `lintPlugin` and `docsPlugin` below are `SdkPluginConfig` values.

```typescript
import { query } from "@anthropic-ai/claude-agent-sdk";

for await (const message of query({
  prompt: "Hello",
  options: { plugins: [lintPlugin, docsPlugin] },
})) {
  console.log(message);
}
```